Kwame, a site reliability engineer, is writing the conditions under which a workload's token should be trusted by his Anthropic organization. He plans to fill in two conditions and leave the others blank. Does a token need to meet one of them or both, and what happens with the blanks?

In the Claude API's federation rules, the `FederationRuleMatch` object answers the question "Does the incoming JWT qualify?", where the JWT is the token the workload presents. Every populated field must pass, and omitted fields are skipped.

So if Kwame sets both `subject_prefix` and `audience`, a JWT qualifies only when it passes both; passing one is not enough. The `claims` and `condition` fields he left out are simply not evaluated. He can't omit everything, though: at least one of `subject_prefix` (not a wildcard-only value like `*`), `claims` or `condition` is required.